`forceLoginOrgUUID` is a Claude Code managed setting that restricts login to specific Claude Enterprise organizations. It accepts one org UUID or an array, and login to any other org is blocked. A single UUID also auto-selects that org at login. Its companion `forceLoginMethod` takes `claudeai`, `console` or `gateway`. Pairing them is recommended so users skip the account-type chooser, though the org restriction applies without the second key.

```json
{
  "forceLoginOrgUUID": "<enterprise-org-uuid>",
  "forceLoginMethod": "claudeai"
}
```